**Q: Our webhook handler, built on the Anthropic PHP SDK, pulls `data.id` from every event to find the resource. Is that still the right field?**

It has been deprecated. Version 1.21.0 of the Anthropic PHP SDK, released on 2026-12-14, added named resource IDs to webhook event data and deprecated `data.id`. A named resource ID is a field whose name says which kind of resource it identifies, and `session_id` is one example.

Update the handler to read the named field in the event data rather than `data.id`. Version 1.21.0 made a similar move for delete responses, adding fields such as `skill_id` and deprecating their `id`.